# Troubleshooting mcpdo: refused calls and daemon errors

These entries cover `mcpdo`, the experimental connection client shipped with the MCP Inspector in `@modelcontextprotocol/inspector`, and `mcpdod`, the local background daemon that holds its connections.

**Commands fail with `daemon_version_mismatch`.** `mcpdo` compares its release with the daemon's and refuses a daemon that comes from another release of the package, which is the situation after an upgrade. Stop the old daemon, and the next command starts a fresh one:

```bash
mcpdo daemon stop
```

Stopping the daemon closes every connection it holds.

**Commands fail with `daemon_unverified`.** Before it sends anything, `mcpdo` requires the daemon to prove that it holds the daemon token, so an impostor listening on the socket or pipe receives nothing. A daemon from a release older than this check cannot pass it. `mcpdo daemon stop` cannot reach such a daemon either, so end the process directly, or use Task Manager on Windows:

```bash
pkill mcpdod
```

**The daemon is gone.** It exits on its own about a minute after its last connection closes, and `mcpdo` starts it again on demand. `mcpdo daemon status` shows whether one is running, which connections it holds, and the idle countdown.

**Calls on one connection are refused.** Check for a parked elicitation, which is a question the server asked mid-call while the command ran from a script or agent. A connection holds one of these at a time and refuses other calls until it is answered. Reply with `mcpdo elicitation/respond <elicitationId>` and the form fields or a flag such as `--cancel`. Left alone, the parked elicitation is cancelled after 10 minutes.